Claude Models on Google Cloud (Anthropic managed) does not let a developer configure the workspace-level data residency settings. Workspace geo, which governs where data is stored at rest, is not configurable; every workspace uses `"us"`. The workspace's inference geo settings, which on the Claude API are `default_inference_geo` and `allowed_inference_geos`, cannot be configured either. Data residency itself is still available there through the Messages API on supported models.